The 24 KB clip is a size rule for tool payloads in Claude Platform's hillclimb eval reports. It applies to the embed, which is the run data placed inside `report.html`. Any tool payload larger than 24 KB is clipped there, and the embed includes a pointer to the trace file. The threshold is distinct from the 1 KB minimum at which repeated transcript strings move into the embed's `strtab` string table.